**Sent one new tool in a session update. The other tools vanished. Why?**

The update replaced your list. In Claude Managed Agents (beta), the `tools` and `mcp_servers` arrays given to `sessions.update()` are full replacements, and nothing is merged with what the session had before. An array holding a single tool leaves the session with that single tool.

Appending takes three steps: `GET` the session, add the new entry to the existing array, and `POST` the complete array back. Carry the existing entries over intact, including the built-in toolset's `default_config` and `configs` and each custom tool's `permission_policy`. The same read-modify-write sequence applies when you add a server to `mcp_servers`, and the session must be `idle` when you send the update.